After importing memory from another AI service into Claude, you may notice that a personal detail with no connection to your work is missing. Claude may not keep that kind of imported detail. The cause is the work-related focus of Claude's memory, which is meant to improve how well Claude collaborates with you. Asking Claude in chat is one way to add specific information you want remembered.